**When the same correction keeps coming up in Cowork**

Telling Claude "don't use Oxford commas" or "share the bottom line up front in your responses" in one Claude Cowork task after another is a sign that the preference deserves a permanent home. It can be moved into global instructions, the brief saved in Settings that Claude references in all sessions. Building the brief this way is normal: a handful of sentences is enough to begin with, and recurring feedback shows what to write next.